**Q: I'd rather not set up a whole GitHub repo for one Claude Tag plugin. Can I just upload it somewhere?**

Yes. Uploading an archive is the alternative to syncing a skills repository from GitHub. A plugin is a bundle of one or more skills, the instruction sets that teach Claude a tool or process. As an admin, open **Organization settings > Plugins & skills**, click **Add**, and choose **Upload a plugin**.

The menu differs in one case. If your organization settings list **Policy** as its own page, open **Plugins** instead, click **Add plugins**, and choose **Upload a file**. Either way, the upload puts the plugin in your organization's catalog, and you still have to attach it before Claude Tag can use it in channels.